To make a Claude Code skill description strong, write it in third person and fill it with specific phrases and concrete scenarios. One model opens: `This skill should be used when the user asks to "create a hook", "add a PreToolUse hook", "validate tool use", or mentions hook events.` By contrast, "Provides guidance for working with hooks." fails as vague, lacking trigger phrases and not third person. Both examples illustrate the weak-trigger mistake in the skill-development skill from Anthropic's plugin-dev toolkit.